# What a session budget cap does to scripts in Claude Managed Agents

Claude Managed Agents (beta, header `managed-agents-2026-04-01`) supports session budgets together with async tools. In a session with async tools, the agent's scripts make tool calls, and those scripts and calls can still be open at the moment the session reaches its budget cap. The server treats new work and existing work differently.

**New work is refused.** New calls don't run at the cap. The first call that a script makes returns an error. A script that makes another call after that error is ended by the server once its open calls have results.

**Existing work can go on.** Open scripts and their open calls can continue, and they add to the list cost until they end. A call that you allow at the cap still runs. Cost can therefore keep growing after the session reaches its cap.

Two kinds of existing work are handled more strictly:

1. **Paused scripts.** The server can pause scripts because the agent has a lot of unread output. At the cap, it ends them once none of that thread's calls runs or waits on you, meaning waits for your answer. To keep these scripts, raise or remove the budget before any of the thread's open calls gets a result. For a call that waits on you, change the budget before you answer it.
2. **MCP Tasks.** An MCP Task is a call that an MCP server runs and that can last longer than the usual time limit for an MCP tool. If MCP Tasks are the only calls that run on a thread at the cap, the server cancels them and ends their scripts. It also closes those scripts' open calls, including calls that wait on you.